**The `claude_in_slack_*` settings describe Claude Tag**

In the Claude Compliance API's effective organization settings (GET `/v1/compliance/organizations/{organization_id}/settings`), three booleans that begin with `claude_in_slack_` cover Claude Tag.

- `claude_in_slack_enabled` ("Claude Tag") reports whether members can use Claude Tag.
- `claude_in_slack_direct_messages_enabled` ("Allow direct messages") reports whether members can send direct messages to Claude Tag.
- `claude_in_slack_verified_domain_required` ("Restrict to your verified domains") reports whether a member's Slack email address must be on a verified domain before they can connect Slack to their Claude account in this organization.